A new agent at ABC Legal often costs more than it returns, because it is still young and running on larger models. Writing evals, switching to cheaper and faster models and trimming tokens later turn the result positive, a path described as a J-curve. The company measures it from figures that each of its Claude Managed Agents sends to a data warehouse after every run, stating its value in hours and dollars. Value delivered set against running cost is what ABC Legal tracks as the efficiency ratio.